Some Claude Platform features cannot be reached from a HIPAA-ready API organization, and Anthropic's Business Associate Agreement (BAA) does not cover them either. A developer working in such an organization has to build without them. Five features are both uncovered and inaccessible: Web Fetch, Code Execution, the Batch API, and two betas, the Skills API and the Files API.